`GET /v1/compliance/apps/chats/{chat_id}/messages`, called Get chat messages, belongs to the Claude Compliance API and is available only to Claude Enterprise organizations. Its response has two layers. The top level describes the chat with fields such as `id`, `name`, `created_at`, `updated_at`, `deleted_at`, `href`, `model`, `organization_uuid`, `project_id`, `user` and `tags`. Beside them sits `chat_messages`, an array of messages sorted by `created_at`. The call needs a Compliance Access Key with the `read:compliance_user_data` scope, and an Admin API key gets 403 Forbidden.

```bash
curl --fail-with-body -sS \
  "https://api.anthropic.com/v1/compliance/apps/chats/claude_chat_01H5CWunD7RpVJ5bHa8RCkja/messages" \
  -H "x-api-key: $ANTHROPIC_COMPLIANCE_ACCESS_KEY" \
  -H "anthropic-version: 2026-10-21"
```